**Decision guide: Zoom MCP or REST for a meeting request**

This guide follows the zoom-mcp skill in the Zoom plugin, a partner-built Claude plugin in Anthropic's knowledge-work-plugins repository. It sorts requests between Zoom MCP, the Zoom tools offered through the Model Context Protocol, and the Zoom REST API.

**Does the request make, change, enumerate or remove a meeting?** If so, the skill sends it to REST. Each REST operation it lists has a matching sample prompt:

| Operation assigned to REST | Sample prompt |
|---|---|
| Create a meeting | "Create a 45-minute design review for next Tuesday." |
| Reschedule or update a meeting | "Move my Q1 planning meeting to Friday at 3pm Pacific." |
| Delete a meeting or occurrence | "Delete the team sync meeting scheduled for March 10th." |
| List scheduled meetings deterministically | "Show me all my scheduled meetings for this week." |

The final row changes nothing on the calendar, and the skill still routes it to REST, since deterministic listing is on the REST side.

**Is the request about what a meeting contained or produced?** Zoom MCP is the choice here. By the skill's account it is good for searching across meetings semantically, fetching assets linked to a meeting, retrieving recording resources, and creating Zoom Docs from Markdown.

**Does the conversation begin with content and possibly turn to scheduling later?** The skill's hybrid pattern applies. When a user opens with meeting content or recap intent, Zoom MCP is used first. A handoff to the REST API happens only if the next action turns into a deterministic resource-management step, such as moving the meeting to another day.